Retrieving Zoom Virtual Agent transcripts, surveys, engagements, query details or variable details involves five Zoom APIs: Get ZVA transcripts, Get ZVA Surveys, Get ZVA engagements, Get ZVA query details and Get ZVA variable details. The Zoom plugin for Claude, a partner-built plugin in Anthropic's knowledge-work-plugins repository, includes a reference of classic OAuth scopes that places all five under one scope meant for viewing ZVA engagements. That scope, found in the ZoomVirtualAgent category, is named `zva_report:read`.